Showing a reply live and keeping the finished result afterward are two separate needs, and a single streaming request to the Claude API can meet both. A TypeScript tutoring app, for example, might print an explanation as it is generated and then log its token count. With the Anthropic TypeScript SDK, the live part comes from `stream.on("text", ...)`, which supplies every delta string on arrival. The finished part comes from `finalMessage()`, which supplies the whole `Anthropic.Message`.

```typescript
stream.on("text", (piece) => process.stdout.write(piece)); // live fragments
const done = await stream.finalMessage(); // complete Anthropic.Message
```